**Q: Our organization is going through a verification program, and I've inherited the job of tracking it. Does the Compliance API show those steps?**

It does, through `GET /v1/compliance/activities`. Applying to a verification program is logged as `verification_program_application_created`, and submitting evidence for the organization's verification is `verification_evidence_submitted`. Account links in the Verification Portal have two types: `verification_portal_account_linked` when an account is linked to the organization there, and `verification_portal_account_unlinked` when a previously linked account is unlinked. Supply these values in the `activity_types[]` query parameter to see just the verification history.